**What should our logging middleware capture when Claude refuses a request billed to a linked customer?**

Record two things for every refusal in linked billing (beta): the complete `error.message` and the request ID. The header that holds the ID depends on the endpoint:

| Endpoint | Request ID header |
| --- | --- |
| `/v1/messages` | `request-id` |
| `/v1/chat/completions` | `x-request-id` |

One case breaks the pattern. A `401` for an access token comes back in the `/v1/messages` error form, with the `request-id` header, on both endpoints. Middleware for `/v1/chat/completions` therefore has to read `request-id` for that error.